Halfway through a long travel guide, a freelance writer wonders whether a notes plugin for Claude offers actions for adding, changing, shifting, removing or rolling back pieces of content, and whether it has anything for Markdown text.

The Craft plugin, listed on the Claude Marketplace as "Notes & second brain", provides six tools named for blocks and one named for Markdown:

```
blocks_get
blocks_add
blocks_update
blocks_delete
blocks_move
blocks_revert
markdown_add
```

The block tools carry the verbs get, add, update, delete, move and revert, which line up with the actions on the writer's list. Of Craft's 24 listed tools, `blocks_revert` is the only one with revert in its name. The Markdown question is answered by `markdown_add`, which appears in the same tool list. These seven tools belong to a plugin meant for creating structured documents directly from Claude.